**Claude Tag ticket filing: conditions to check**

Claude Tag can file tickets from call transcripts, but two checks come before you ask for it. The tracker connection in that particular channel must be able to create tickets; if it can't, leave ticket filing out of the request. And when the tracker has more than one board, the request should name the board on which the tickets belong.